**We're on Claude Enterprise and our primary owner is moving to another role. Do her IP allowlist keys lose their power?**

No. An Enterprise Admin API key with the `write:ip_allowlist` scope keeps working after its creator changes role or leaves, so it can still read and replace the list through the IP allowlist Admin API (beta). Controlling it is up to you: store the key in a secrets manager, limit who holds it, and delete it when you no longer use it.

The handover is a good time to check which tools hold write access. A tool that only reads the list, such as an audit script, should get a key with `read:ip_allowlist`, which can't replace the list.